**Deciding whether claude.ai memory follows you to Claude Desktop on 3P**

Imported memory takes effect immediately: Claude draws on it in chats, tasks, and scheduled tasks. For that reason, memory should come only from an export that the importing user created personally. Claude Desktop in third-party (3P) mode, from version 20.10192.0 on, offers the choice at the import wizard's **Review** step whenever the claude.ai export holds memory. Choosing a downloaded file leaves the option off initially, while signing in to claude.ai preselects it. The option is labeled **Bring Claude’s memory too**.